**Briefing: Claude for Microsoft 365 in the Claude Enterprise security center**

*The change.* On December 16, 2026, Anthropic announced in the Claude changelog that the security center in Claude Enterprise now covers Claude for Microsoft 365. In that announcement, Claude for Microsoft 365 refers to Claude in four Office apps: Excel, Word, PowerPoint, and Outlook. The changelog entry is titled "Security center now covers Claude for Microsoft 365" and lists Enterprise as its account type.

*Who it is for.* The update is addressed to Claude Enterprise admins. They can review the security controls for Claude in those four apps in the same place as the rest of their organization's Claude settings.

*What the security center does.* The security center is a feature of Claude Enterprise that takes an organization's Claude settings and compares them with the configuration that Anthropic recommends.

*What the Microsoft 365 controls cover.* Anthropic names four areas:

1. Access, meaning who has access to Claude for Microsoft 365.
2. Cross-app work, meaning whether Claude can work across Office apps.
3. Code execution.
4. Microsoft Purview sensitivity labels.

The two lists of four describe different things. Excel, Word, PowerPoint, and Outlook are the apps whose Claude controls appear in the security center, while access, cross-app work, code execution, and Microsoft Purview sensitivity labels are the subjects of those controls.